**Q: I just opened the claude-for-work collection on Claude Academy. There's a part about setting up tools. Is that where I have to do both a spreadsheet exercise and a presentation exercise?**

No, you only choose one of them. In Claude Academy's "claude-for-work" collection, found at academy.claude.com/collections/claude-for-work, the step is titled "Set up your everyday tools." It offers two paths: working in a spreadsheet with Claude, or making a slide deck. The instruction for that step is "Pick one," so the two are alternatives. Someone whose day is mostly rows and columns might go with the spreadsheet option, while someone who often presents could take the slide deck option.